**`/plugin install <name>@<marketplace>` in Claude Code**

The command below installs a named plugin from a named marketplace:

```
/plugin install <name>@<marketplace>
```

Claude Code 2.1.339 (December 7, 2026) changed it so that typing it installs the plugin right away, at user scope. Earlier it opened the plugin's details screen. In the same version, open sessions started loading newly installed plugins on their own, where previously they asked or waited for `/reload-plugins`.